**Code review: vault-backed session for an agent with MCP tools**

The change under review uses the Python SDK and the Claude Managed Agents beta. The agent calls MCP tools that require authentication, and the author added a helper to start a session (an agent instance within an environment):

```python
vault_session = client.beta.sessions.create(
    agent=agent.id,
    environment_id=environment.id,
    vault_ids=[vault.id],
)
```

**Approved: the credentials.** Passing `vault_ids` at creation points the session at a vault that holds stored OAuth credentials. The value is correctly a list of vault IDs, even with a single vault. The separate token refresh job proposed in the description can be dropped, because Anthropic refreshes the tokens on the developer's behalf.

**Change requested: nothing starts the work.** The helper is named as if it runs a task, yet it only creates the session. Sessions track progress as state machines, while the execution itself comes from events. Add a `user.message` event after creation:

```python
client.beta.sessions.events.send(
    vault_session.id,
    events=[
        {
            "type": "user.message",
            "content": [
                {"type": "text", "text": "List the files in the working directory."}
            ],
        },
    ],
)
```

**Question answered: no warm-up event is needed.** The author asked whether a throwaway message should be sent to trigger sandbox setup. It should not. Provisioning of the environment's sandbox begins as soon as the session is created, with or without an event, so the first tool call isn't held up by it.